Before opening Claude to many departments, an organization wants evidence that its setup works. Admins get it by enlisting 1–2 champions in each participating department, choosing 2–3 success metrics in advance, creating feedback loops such as a pulse survey or dashboard review, and picking a starting governance posture. Initial connectors are turned on org-wide, with security reviewing them by risk tier (read-only ones often lead), and the launch is announced to the group. Champions test Anthropic's pre-built function plugins, write 2–3 starter skills for themselves, and flag wins and blockers. This stage is Phase 1, the Pilot.